**Q: How does Claude know what's in my ClickFunnels account before it starts changing things? I'm curious about the order of operations.**

The ClickFunnels connector for Claude uses what its listing calls a discovery-based design. The work happens in two stages. First, Claude explores what is available in a category of your ClickFunnels account. After that, it reads, creates or updates records on your behalf. If you ask Claude to update some course content, for instance, exploring what is available in the relevant category comes before the update itself. Any write that follows is performed through the ClickFunnels V2 API with your permissions.